**The job that runs too soon after midnight**

Lucía, an operations engineer, schedules a job at 00:15 UTC to collect the previous day's spending for every division. It fails each night with a 400 error and the code `day_not_settled`, yet it works when she reruns it by hand in the morning.

The job calls the Analytics API in Claude for Government with a tenant usage key, a beta key that reads usage and estimated cost across a tenant's organizations. The code means that the range covers a day that can't be read yet. Yesterday becomes readable from 01:00 UTC today, and until then a range that covers it returns this error.

Lucía can move the job so that it sends the request after 01:00 UTC, or end the range before the day that the error message names. Today (in UTC) is handled differently: it is left out of a range that includes it.